The Google Cloud Storage version of customer-owned storage for Enterprise Frontier Safeguards (EFS, in beta) calls for four items, all created by you in your own cloud account: a bucket, an encryption key, custom roles, and grants to Anthropic's accounts. Encryption of the bucket is the key's job. Access for Anthropic comes from the grants.